One analyst's workstation seems to ignore the company's Claude Code policy while everyone else's follows it. The help-desk technician needs to know whether that machine ever downloaded the configuration.

The policy comes from server-managed settings, which Claude Code fetches from Anthropic's servers for Teams and Enterprise organizations. To see how the fetch went on that machine, the analyst runs this command, which needs Claude Code v2.1.248 or later for this check:

```
claude doctor
```

The `Managed settings (remote)` line reports one of four outcomes:

* The delivered settings loaded.
* The organization has no server-managed settings configured.
* The fetch failed, with the cause and whether a cached policy still applies.
* Claude Code skipped the fetch, with the reason.

If the fetch hasn't finished yet, the line says that it is still in progress.